On missing punches, the payroll-prep skill in Anthropic's small-business plugin gives Claude a firm rule: "Never fill a missing punch with an assumed time." A punch is a clock-in or clock-out record on a timesheet. When a shift shows a clock-in but no clock-out, the skill treats the hours for that shift as unknown, and unknown hours are what Claude reports.